**Decision guide: moving Binder Gauntlet to your own target**

Binder Gauntlet is a binder-design skill in Anthropic's anthropics/life-sciences repository that runs under a program grant. These questions, drawn from its guide, apply before a run on new material.

**Is the input patient-derived, or protected health information (PHI)?** Do not send it. During the beta the program is covered by no Business Associate Agreement (BAA), so PHI workloads are out of scope. An organisation set up under a BAA cannot receive a grant.

**Do you have the right to process the sequences and structures?** If not, they must not be sent.

**Is the work inside your declared use case?** Anything outside it should not be sent. Anthropic monitors usage against the declared scope, and when something looks out of scope it notifies your admin and allows one week to explain, narrow the scope or dispute it. Screening is done by automated systems. People at Anthropic review only flagged activity, in rare circumstances.

**Is the target public or your own?** The first run involves nothing sensitive, because the target is public and the designs are new sequences that belong to you. With your own target, its identity, the chosen site and the designed sequences may all be confidential. The work volume, the image registry and the outputs then belong somewhere such material is allowed. The same material appears in the transcript and the job logs.

**Where will the files end up?** Claude writes every output file to your working folder or work volume and writes nothing back to the repository. On a cluster, the session creates objects only in the namespace that you name, and it labels everything it creates so that it can remove only those objects.